**Five capabilities declared by an engagement-aware Zoom app**

Five capabilities are declared before anything else happens in the Zoom Contact Center web example that comes with Claude's partner-built Zoom plugin, found in the anthropics/knowledge-work-plugins repository. They are `getRunningContext`, `getEngagementContext`, `getEngagementStatus`, `onEngagementContextChange` and `onEngagementStatusChange`. The app, which keeps state per engagement, lists them together with the version string `"0.16.0"` in the object that it hands to an awaited `zoomSdk.config`:

```javascript
await zoomSdk.config({
  version: "0.16.0",
  capabilities: [
    "getRunningContext",
    "getEngagementContext",
    "getEngagementStatus",
    "onEngagementContextChange",
    "onEngagementStatusChange",
  ],
});
```